When a developer wants Claude's help with a headless C++ Zoom bot, an application that captures or injects raw audio and video, a custom Qt/GTK interface, or a Docker setup for the Zoom Video SDK on Linux, one skill in the partner-built Zoom plugin holds that guidance. Six trigger phrases are listed for it: "linux video sdk", "zoom linux", "raw data linux", "qt zoom", "gtk zoom" and "virtual audio linux". It carries the setting `user-invocable: false`. The skill is named `video-sdk/linux`, and its file is `partner-built/zoom-plugin/skills/video-sdk/linux/SKILL.md` in the anthropics/knowledge-work-plugins repository on GitHub.